For a company retrospective, Tom wants to see the very first user profiles his organization created on the Claude API. Every request he sends shows the most recent ones, and he has been paging to the end by hand to reach the early records.

The `order` query parameter of the List User Profiles endpoint, `GET /v1/user_profiles`, flips the direction. It applies to whichever field the `order_by` parameter selects, either `created_at` (the default) or `name`. With `desc`, the default direction, results run newest first for `created_at` or in descending name order for `name`. With `asc`, they run oldest first or in ascending name order.

Since `order_by` already defaults to `created_at`, Tom adds just one parameter:

```bash
curl "https://api.anthropic.com/v1/user_profiles?order=asc" \
    -H 'anthropic-version: 2026-10-21' \
    -H "Authorization: Bearer $ANTHROPIC_API_KEY"
```